Suppose the worst happens and an AI coding tool on a developer's laptop goes wrong. An IT administrator at a game studio wants to know how far the damage could spread. Anthropic's "The enterprise guide to securing coding agents" (November 23, 2026) frames this as "Is blast radius bounded by the environment?" and says that such a boundary limits the severity, and therefore the risk, of an incident. A good vendor answer, according to the guide, is kernel-level sandboxing that admins can require and set to fail closed, or an isolated virtual machine (VM) for each session. It also includes egress allowlisting at the network layer, which restricts outbound traffic to approved destinations. If the vendor instead says "The agent is instructed not to leave the working directory," the administrator is hearing the guide's example of a weak answer.